**Q: I have dozens of projects in standalone Claude Design. Is there a bulk move? I can't find one.**

Yes, it starts from the Artifacts page in Claude on the web. If you belong to more than one Claude organization, select the right one first. Then click "Move" in the "Claude Design lives here now" banner, or "Move your projects" above your list.

If neither button shows, open the Claude Design menu and choose "Move from standalone…" or "Move." The menu opens from the "…" button on the Design tile. With no Design tile, use the "…" button at the top right of the page.

Most people then get a list of their own projects, templates, and design systems to pick from. Standalone copies of moved projects become read-only for everyone.